Lucía uses a Claude Code mod that is supposed to show a chart in her terminal. Where the picture belongs, she gets only a dim line of descriptive text, even though other programs display images in the same window.

That line is the `alt` text of the mod's `Image` element. The environment variable `CLAUDE_CODE_FORCE_TERMINAL_IMAGES` addresses it: set to `1`, it makes Claude Code draw mod `Image` elements as pictures.

```bash
export CLAUDE_CODE_FORCE_TERMINAL_IMAGES=1
claude
```

Use it when two things are true: the terminal draws kitty graphics protocol images with Unicode placeholders, and an `Image`'s dimmed `alt` text still appears. Lucía should first confirm that her terminal supports that specific method, since there are environments where the variable should not be set.